**Q: My script marks a Claude Tag channel setting as "inherited" when it's null and "overridden" otherwise. That's the right test, isn't it?**

No, check the source instead. In a response from the Claude API's beta Get Slack Channel endpoint (`GET /v1/organizations/claude_tag/slack_channels/{id}`), the `sources` object names the settings level that each value comes from. It does so whether or not you pass `include_inherited=true`.

The null test is fragile because `settings` changes meaning between the two modes. By default it holds only what the channel stores. With `include_inherited=true` it holds what applies after higher levels are counted, so an inherited setting can carry a real value. Read the matching member of `sources`, such as `sources.model` for `settings.model`, to tell the channel's own value from an inherited one.